`/create-docker-mcp-tunnel [deployment-dir]` is the command that Anthropic's mcp-tunnels plugin provides. It drives the MCP tunnels quickstart from start to finish on the user's own machine, with Docker Compose and manually supplied credentials, which is the shortest path for local testing. The deployment directory is an optional argument:

```
/create-docker-mcp-tunnel
/create-docker-mcp-tunnel ~/work/my-tunnel
```